Amal Chaudhary has a hiking trip coming up and no boots that can handle snow. She doesn't know which brands to look at and would like suggestions, including from smaller shops. Shop, a plugin listed on the Claude marketplace at claude.com/marketplace/plugins/shop, is built for this kind of request. Its tagline is "All your favorite brands."

Once Amal adds Shop to Claude with the listing's "Add to Claude" button, she enters her search inside Claude. The listing itself gives snowproof boots as one example query and gift ideas as another. Shop returns recommended products, and according to its listing those recommendations range from local stores to the world's biggest brands. A single search could therefore show her both a neighborhood retailer and a major label.